A developer checking whether some Claude model offers hosted agent sandboxes outside beta will find that none does. Beta status covers all models alike for cloud sandboxes, the containers defined by `type: cloud` environments in Claude Managed Agents. This Python SDK call creates such an environment, and its path goes through `client.beta`:

```python
environment = client.beta.environments.create(
    name="python-dev",
    config={
        "type": "cloud",
        "networking": {"type": "limited", "allow_package_managers": True},
    },
)
```